The Claude Agent SDK, Anthropic's collection of tools for building agents on top of Claude Code, finishes the agent loop by evaluating its work. That loop runs from gathering context to taking action to verifying work. In its September 29, 2025 article on the SDK, Anthropic says agents that can check and improve their own output are fundamentally more reliable: they catch mistakes before they compound, self-correct when they drift, and get better as they iterate.